The **Prompt verdict timeout (ms)** field in Inference hooks, available to Claude Enterprise organizations, sets the time budget an AI security server has for returning an allow or deny verdict on a prompt. Values run from 1 to 10,000ms, and the default is 5,000ms. Look for it beneath the **Check prompts and tool calls** switch; on a page without that switch, it appears under **Failure handling**. The budget spans the entire exchange, and a verdict that misses it counts as an unreachable server. Choose the smallest number your server can reliably meet.